**Turned on context editing in my Claude API agent and costs rose. Why would removing tokens cost more?**

Each clear costs a cache write. Context editing removes stale tool results from the conversation, and the prompt cache matches on an exact prefix, so the part affected by a clear has to be written again instead of read. A 5-minute cache write costs 1.25x the input price, whereas a read costs a small fraction of the input price that differs by model.

Frequent small clears pay for that write over and over, so clear in a few large batches instead. Session length matters too: on an earlier model without preserved thinking, context editing added 73% to the cost of Anthropic's short 20-issue run.